Mei designs the interface for a seat-picker that appears inside a Claude conversation. Her mockup is 640px tall, has a scrolling list inside a scrolling panel, uses tiny seat buttons, and sets pale gray text on white. She asks the developer whether it will pass review.

It would not. The directory checklist in the `build-mcp-app` skill, part of the `mcp-server-dev` plugin in anthropics/claude-plugins-official, sets four widget layout requirements for the Claude connector directory, and each item on it is a hard review criterion. A widget's inline height must be at most 500px. It may have no nested scroll containers. Touch targets must be at least 44pt. Contrast must meet WCAG-AA in both the light and the dark theme. Mei trims the height, removes the inner scroll area, enlarges the buttons and checks her colors in both themes.